"Missing credentials," says the Anthropic SDK inside a public library's catalog-description job. The developer mounted the identity provider's JWT and set the rule ID, and expected that to be enough to call the Claude API without a stored key.

Workload Identity Federation (WIF), the exchange of that JWT for a short-lived Anthropic token, requires three inputs when no profile is active: the federation rule's ID, the organization's UUID, and the identity token itself, given either as a file path or as a literal string in `ANTHROPIC_IDENTITY_TOKEN`. With any one of them unset, the SDK reports missing credentials and does not perform the exchange. Here the organization ID was left out. Set all three, or configure a profile instead:

```bash
export ANTHROPIC_FEDERATION_RULE_ID="fdrl_..."
export ANTHROPIC_ORGANIZATION_ID="<organization UUID>"
export ANTHROPIC_IDENTITY_TOKEN_FILE="/var/run/secrets/anthropic.com/token"
```